# Troubleshooting: SSH errors when adding a Claude Code plugin marketplace

A marketplace is a catalog that Claude Code installs plugins from. When the marketplace lives in a git repository, Claude Code clones it, and several failures trace back to SSH.

**`Fetching the marketplace from GitHub failed on both attempts`**

Adding or updating a marketplace can produce this message. Read the full output, which contains two errors: one labeled `SSH` and one labeled `HTTPS`. Only one of them needs your attention. If you have added an SSH key to your GitHub account, work on the SSH error. If you haven't, work on the HTTPS error.

**`SSH host key is not in your known_hosts file`**

You added a marketplace over SSH from a host you have never connected to. Claude Code clones with `StrictHostKeyChecking=yes`, so it refuses a host whose key you haven't accepted, and it doesn't accept the key for you. The error includes a `ssh -T git@<host>` hint. Connect once from your terminal, accept the fingerprint, and retry:

```shell
ssh -T git@github.com
```

**`SSH host key has changed`**

This message appears when the host's key has changed. It comes with a different hint, `ssh-keygen -R <host>`, in place of the `ssh -T git@<host>` hint. The wording tells you which case you are in: a host that is new to you, or a host whose key is different now.

**Avoiding SSH for a public repository**

If the marketplace repository is public, add it by its `https://` URL. Claude Code then doesn't use SSH for the clone, so host key errors don't arise.